The Messages API is the only API listed for threshold compaction on three platforms: Claude Models on Google Cloud (Google managed), Microsoft Foundry (hosted on Anthropic) and Microsoft Foundry (hosted on Azure). None of the three has a Managed Agents entry for the feature. Threshold compaction, in beta on each, summarizes older context once input tokens reach a trigger, and a Messages API request opts in with a `compact_20260112` edit in `context_management.edits`.